**I'm new to Anthropic's legal plugin and want to know what I'll be reading afterward. How is a /review-contract report laid out?**

The /review-contract skill in the Legal Productivity Plugin tells Claude to structure its output under five headings, in this order:

```
## Contract Review Summary
## Key Findings
## Clause-by-Clause Analysis
## Negotiation Strategy
## Next Steps
```

You start with the summary, which identifies the document, the parties and the basis of the review. The top issues follow under Key Findings. Clause-by-Clause Analysis then repeats one block for each major clause. The report closes with the recommended negotiating approach and, last, the specific actions to take. The skill also says that qualified legal counsel should review the analysis before anyone relies on it for legal decisions.